**Q: I'm on "Ask each time" in the Claude mobile app. Some voice chats end with no sharing card at all. Are those recordings kept? And where does the audio sit before I decide?**

Those recordings are deleted. Anthropic retains only the voice audio you choose to share. Tapping "No thanks" on the sharing card deletes the recording, and so does getting no card, unless you've selected "Always allow," which shares eligible conversations automatically.

Under "Ask each time," the recording is held temporarily until you decide, usually for less than a day. If you don't share it, it is deleted. This applies to Claude for iOS and Android, currently the only apps with voice recording sharing, on Free, Pro, Max, and Ultra plans.